**Claude's workflow buttons as a picture of MCP prompts**

The workflow buttons below the chat input in Claude's interface let users quickly start common tasks like writing, learning or coding. They illustrate the user-controlled pattern of prompts in the Model Context Protocol (MCP). A prompt is the MCP server primitive for predefined workflows, and it is the user who decides when one begins, through a direct action such as clicking a button.